No extra activation step is needed after adding a skill from the directory in Claude: the skill is already on, and Claude can draw on it automatically whenever it is relevant. A user who wants to stop that can switch the skill off whenever they like and switch it back on later, since it remains in the directory. Installed skills are listed in Customize > Skills.